**Removing noise from an irrigation planner's tests**

Monday's and Tuesday's scores for a farm-irrigation planner on the Claude API differ, though nobody edited anything. The tests draw rainfall from a random weather simulator, list fields in whatever order a set yields them, and read from a folder named after the current time.

Each of these adds run-to-run variance unrelated to the system being evaluated. The usual sources are unseeded randomness, stochastic simulators without a fixed seed, unordered iteration that reaches the model or the grader (the scoring code), and timestamp-dependent paths.

A deterministic eval setup takes three steps:

- Pin the seeds, including the weather simulator's.
- Sort anything whose order matters, such as the field list placed in the prompt.
- Run with the sampling parameters intended for production.

The time-stamped folder deserves attention too, as one more source of the same drift.